**Q: Say an alert goes off and something is wrong in production. Is there anything in the Honeycomb plugin for Claude that can dig into the problem over several steps on its own?**

That is the purpose of the `honeycomb-investigator` agent. The Honeycomb plugin's listing in the Claude plugin marketplace says to use it when a user needs an autonomous, multi-step investigation of a production issue using Honeycomb. The example context in its description is a user who received a PagerDuty alert about high latency. It is one of two agents in the plugin. The other, `instrumentation-advisor`, is for improving an application's observability by analyzing its codebase against what Honeycomb actually receives.